Claude Models on Google Cloud exists in two forms, and the web search tool is stable on both with different capabilities. Claude Models on Google Cloud (Anthropic managed) supports dynamic filtering, in which Claude runs code to filter search results before they reach the context window; that feature comes with `web_search_20260209` and later. Claude Models on Google Cloud (Google managed) offers only the basic tool, `web_search_20250305`, with no dynamic filtering.